The Sent connector for Claude, used for customer messages on SMS, WhatsApp and RCS, lets Claude view a message's content, its channel, its status and its delivery events. The listing names five delivery events: queued, sent, delivered, read or failed. The connector's message tools are `messages.send`, `messages.get` and `messages.activities.list`.